The spring seed catalog launches soon, and Helen, who does marketing for a garden center, needs an announcement email in Klaviyo. Writing the words is only part of it. She also has to decide who receives it, who is left off, and what to check before sending.

The `klaviyo-campaign-drafts` skill covers that whole list. It belongs to the Klaviyo Skills – Automations.app plugin for Claude, whose listing says the skill drafts a Klaviyo email campaign or newsletter with copy, targeting, exclusions, dynamic fallback and pre-send QA. Copy is the text, targeting is the intended audience, and exclusions are the people left out. Dynamic fallback is default content for personalized parts, and pre-send QA is the quality check ahead of sending. What the listing describes is drafting the campaign.

Helen finds the plugin in the Claude plugin marketplace and selects "Add to Claude."